**I've got two jobs for an agent: explain our billing codebase, and process a folder of loose CSV exports. Should both go through Git?** I'm new to self-hosted Claude Managed Agents.

Only the first one. Git repositories suit two situations in self-hosted Claude Managed Agents: you want an agent to review your code or answer questions about it, or you want the agent's changes to land on a branch that your team can review. Explaining the billing codebase fits the first situation, and if you later ask the agent to fix something there, the second applies too. The CSV exports aren't in a repository, so for those files you move the data in and out of the session instead.